**Q: My gateway already routes on the MCP headers. The server behind it can ignore them and just read the body, correct?**

No. SEP-2243 (a Model Context Protocol proposal for Streamable HTTP, created 2026-02-04, status Final) says servers MUST validate that header values match the corresponding request-body values. Without that check, header spoofing becomes possible: the gateway routes on one thing while the server executes another.

A malicious client could send a request to a less-secured region while running operations meant for a high-security region, bypass rate limits by spoofing tenant identifiers, or evade security policies by misrepresenting the operation. In the SEP's conformance tests, `Mcp-Method: tools/call` paired with a body containing `"method": "prompts/get"` must be rejected with HTTP 400 and error code `-32001`.